A university lab manager mistyped a graduate student's email address when asking her to join the lab's Claude organization. The request is still outstanding, and the manager wants to look at it and then withdraw it.

Two endpoints in the Claude API beta reference act on a single organization invite, and both use the invite's ID in the path:

```
GET    /v1/organizations/invites/{invite_id}
DELETE /v1/organizations/invites/{invite_id}
```

Get Invite, the `GET` request, retrieves an invite by ID, so the manager can confirm that he has the right one. Delete Invite, the `DELETE` request, deletes a pending invite. Since the mistyped invite is still pending, it is the kind that Delete Invite is described as removing. He puts the same `invite_id` into both calls, reading first and deleting second.